"How do I let our managed connectors reach resources in our cloud account, and how do I confirm that it works?" Adaeze, a platform administrator at a travel booking company, has this question on her task list. Her company uses Confluent Cloud, including Tableflow for data lake integration.

What she needs to configure is a Confluent Cloud provider integration. The Streaming Skills Plugin in the Claude plugin marketplace includes a skill named `confluent-cloud-provider-integration`, which, according to its listing, guides a user through both setting up and validating one. That covers the two halves of her question.

The listing also states the purpose of the integration: fully-managed connectors and Tableflow reach cloud provider (CSP) resources via a short-lived assumed identity. For Adaeze, this means that the access she is arranging rests on an identity that is assumed and short-lived.